**Joint metadata saving for the MCP server and the authorization server**

A Tunnel OAuth configuration, like split metadata, makes Claude save two documents as a pair for a Claude Enterprise MCP tunnel: the MCP server's metadata and the authorization server's metadata. The refresh depends on how the reads go:

- When both reads succeed, Claude reads both documents again at sign-in once the saved copy is more than 5 minutes old.
- When either read fails, Claude can stay on the saved copy for up to 24 hours.

In the failure case, a correction to either document, for example to `resource`, has to wait.